# The Life of a Group in the Zoom Users API, Stage by Stage

The Groups tag of the Zoom Users API, as inventoried in the Zoom plugin within Anthropic's knowledge-work-plugins repository, can be followed in the order an integration would typically touch it.

**Creation.** POST `/groups` creates a group, and GET `/groups` lists existing ones. From then on, the group is addressed at `/groups/{groupId}`, where GET reads it and PATCH updates it.

**Staffing.** Admins are added with POST and listed with GET at `/groups/{groupId}/admins`. Members follow the same pair of methods at `/groups/{groupId}/members`. GET `/groups/{groupId}/channels` lists the group's channels.

**Configuration.** Three paths each pair a GET for reading with a PATCH for updating. General settings are at `/groups/{groupId}/settings`, locked settings are at `/groups/{groupId}/lock_settings`, and webinar registration settings are at `/groups/{groupId}/settings/registration`.

**Backgrounds.** Virtual Background files for the group are uploaded with POST (`uploadGroupVB`) and deleted with DELETE (`delGroupVB`) at `/groups/{groupId}/settings/virtual_backgrounds`. A matching pair exists for individuals at `/users/{userId}/settings/virtual_backgrounds`, with operation IDs `uploadVBuser` and `delUserVB`.

**Changes in membership.** The placeholders differ between the two roles:

```
PATCH  /groups/{groupId}/members/{memberId}
DELETE /groups/{groupId}/members/{memberId}
DELETE /groups/{groupId}/admins/{userId}
```

A member can be updated or deleted by `{memberId}`, whereas an admin is deleted by `{userId}`.

**Removal.** DELETE `/groups/{groupId}` deletes the group itself.